**Sending a null budget from Go, Java, Rust or PHP**

Removing a session's cost cap in Claude Managed Agents (beta) requires a null `budget` in the update, and four SDKs express it with a dedicated construct. PHP routes the null through request options as `requestOptions: ['extraBodyParams' => ['budget' => null]]`. Rust calls `.budget(Nullable::Null)`, and Java calls `.budget(Optional.empty())`. Go builds a typed null with `Budget: param.NullStruct[anthropic.BetaManagedAgentsBudgetLimitParam]()`. Whichever language sends it, the session can't be given a budget again once the cap is gone.